**Pulling every message from a client folder**

An interior designer files her project email under a Gmail label with a space in its name, and she wants a skill to retrieve those threads reliably. The Gmail inbox traps guide in Anthropic's Small Business plugin gives a two-step method. A skill first calls `list_labels` to confirm that the label exists and to see how many messages it holds. It then searches using the label's display name, the name a person sees, not its ID:

```
label:Leads
label:AP
label:Support
label:"Client work"
```

The last line shows the rule that matters for the designer: a multi-word label name takes quotes. The reason for avoiding IDs is that, according to the guide, an ID query such as `label:Label_2` can return nothing at all, with no error, even when the label is full.